`session_id:` is the keyword that tells `client.beta.sessions.resources.delete` which Claude Managed Agents session to detach a resource from. In this Ruby SDK beta method the positional slot belongs to the resource ID, the `sesrsc_` value returned when the resource was added. That order differs from `resources.add` and `resources.list`, where the session ID is the positional argument.

```ruby
client.beta.sessions.resources.delete(resource.id, session_id: session.id)
```